Prefix-break reporting in the Claude API has three surfaces. A prefix break happens when a replayed thinking block, on a model with preserved thinking such as Claude Fable 5.2, no longer matches the conversation that produced it. Ranked by reliability:

1. `input_transformations` in the response body, which is the contract. It needs the beta header `thinking-binding-controls-2026-08-01`.
2. The response header `anthropic-thinking-prefix-mismatch`, a diagnosis that Anthropic has not published and that is only sometimes present.
3. The text of the 400 error, returned when `thinking.block_binding.prefix_mismatch_behavior` is `"error"`.